The virtual machine that runs the shell commands of tasks in Claude Desktop on third-party (3P) checks for security updates to its own operating system about once a day while it is running. On x64 devices it contacts `archive.ubuntu.com` and `security.ubuntu.com`. On Arm devices, including Macs with Apple silicon, it contacts `ports.ubuntu.com`. These requests use HTTPS on port 443, except before Claude Desktop 19.9903.0, where they use HTTP on port 80.